An IT administrator at a furniture maker wants to look back at what happened in the company's Asana organization during one particular week, narrowed to a single person's actions.

The call for this is `GET /workspaces/{workspace_gid}/audit_log_events`, which returns the organization's audit trail. The asana-api skill's reference in Anthropic's claude-tag-plugins repository marks it as an Enterprise feature.

Its params are `start_at`, `end_at`, `event_type`, `actor_type`, `actor_gid` and `resource_gid`, where a gid is Asana's string identifier for an object. For his question, the relevant ones are `start_at`, `end_at` and `actor_gid`.

One behavior affects how he writes the loop that reads results. The endpoint streams via `next_page` even when it is momentarily empty, so his code can receive a `next_page` along with no events at all.